The breakdown-diagnosis skill in Anthropic's Claude for Manufacturing plugin, published in the GitHub repository anthropics/claude-plugins-official, includes a batch mode as Step 9 of its workflow. This mode produces the "bad actor ranking." It runs across all of a plant's assets instead of a single incident and ranks them by two measures, total downtime minutes and failure frequency. The skill treats this as a different question from "what is wrong with this machine right now." Detailed instructions for the mode are kept in the file `reference/bad-actor-mode.md`.